A corporate development analyst is profiling a family-run manufacturer and wants to know who actually controls the company before her team discusses a bid. She is using the Corporate Development (Corp Dev) template of the tear-sheet skill in the S&P Global plugin, published in the anthropics/financial-services repository. A tear sheet is a short company profile, and this template adds an Ownership Snapshot as section 7.

The block is conditional. It appears only if the tools return ownership data, and it is omitted when they return nothing. When present, it stays compact and covers three things: founder or family control as a percentage, private equity (PE) sponsor details, and institutional concentration. The template includes it because ownership structure directly affects how complex a deal will be and is relevant to integration considerations.